When an engineer is removed from a Claude Platform workspace, the engineer's own Claude API key fails in that workspace shortly afterward. That is how a personal key behaves. An application whose key must survive the removal of the person who created it can use a service account key, which continues to work in that case. What ends a service account key's access to a workspace is removal of the service account itself, and the cutoff follows shortly after that removal.